# Questions from an admin asked to accept Claude's end-customer ZDR terms

*These answers are for an admin whose company plans to offer zero data retention (ZDR) on Claude to its own customers, known as end customers.*

**Where do I find the terms?**
Look for **Platform Zero Data Retention terms** in Anthropic's Verification Portal at https://portal.anthropic.com/programs/platform-terms. Organizations on Claude Platform on AWS or Claude Models on Google Cloud (Anthropic managed) reach the portal from the Claude Console.

**The portal lists nothing. Now what?**
Ask your account team whether you can offer ZDR, which terms apply, and how to accept them. Without an account team, ask the Anthropic sales team. If you accepted ZDR terms earlier, ask the account team whether new ones are needed.

**Must engineering finish first?**
Not to get the terms. Offering ZDR needs an organization for end-customer traffic, a user profile ID on requests for the customers offered ZDR, and an admin who can accept. The terms are obtainable before the first two are complete.

**We have several organizations. How many times do I accept?**
If they're linked in the portal, once, in an organization on the Claude API. That covers each linked organization set to **Customer use**, apart from HIPAA-ready ones. If they aren't linked, either accept in each one, or check for reasons to wait, link them at https://portal.anthropic.com/linked-accounts, and accept once. You can't undo a link yourself.

**Does accepting change anything immediately?**
With Legacy ZDR, yes. It turns on ZDR access to the covered models in every workspace without 30-day retention in the organizations serving end customers, so review how to separate eligible traffic first. On Claude Models on Google Cloud (Google managed), a whole linked project can also get ZDR.